**Glossary: vocabulary for self-hosted workers in Claude Managed Agents (beta)**

**Claiming mode.** The first of two deployment choices is how a worker claims work. The options are always-on and webhook-triggered.

**Session placement.** The second choice is where each session runs. The options are in process and sandbox per session.

**Quickstart worker.** The self-hosted sandboxes quickstart uses one `ant` CLI worker. It polls continuously and keeps every session in a single process, which makes it the always-on, in-process combination.

**Sandbox per session.** In this placement, a poller starts a fresh sandbox for each session that it claims. Prefer it to in-process execution when isolation must be stronger, whether through a fresh filesystem, resource limits, or network controls set per session. Kubernetes users can deploy it with a Helm chart.

**Environments Work endpoints.** These are the API endpoints that you call directly when the CLI and SDK workers give too little control and you implement a worker yourself.

**Custom worker.** A worker that you write takes on the jobs of the SDK workers. Among other things, it acknowledges each work item, sends heartbeats, fetches the agent's skills, and stops the item when the work ends.

**Permission policy.** A session's permission policy determines which tool calls are allowed. A custom worker runs those calls and no others.

**Result events.** A custom worker sends each tool result back as a `user.tool_result` event or a `user.custom_tool_result` event.

**Reference implementation.** The SDK workers' source code shows how these duties are carried out. Go developers read `lib/environments` in anthropic-sdk-go, TypeScript developers read `src/lib/environments` in anthropic-sdk-typescript, and Python developers read `src/anthropic/lib/environments` in anthropic-sdk-python.